**Stay with the fallback or try again**

Two teammates on a mobile app project each had Claude Code crash at launch, and each landed in the classic renderer afterward. Lena finds she likes it and wants it to stick. Omar misses the flicker-free view.

That view is fullscreen rendering, a research preview in the Claude Code CLI, and the `/tui` command serves both of them after a failed fullscreen start.

Lena runs `/tui default`. In this fallback situation the command saves the `tui` setting without relaunching, so her session carries on and the classic renderer becomes her saved choice.

Omar runs `/tui fullscreen` to attempt fullscreen rendering again. If that session doesn't finish starting either, he should report the problem with `/feedback` inside Claude Code or as an issue on the claude-code GitHub repo, naming his terminal emulator and its version.